A chemistry teacher's lab-safety helper, written in Python, wraps every call in checks that look for a declined answer and resend it elsewhere. The Claude Python SDK can do this itself with `BetaRefusalFallbackMiddleware`, which retries a refused request on a fallback model.

```python
from anthropic import Anthropic, BetaRefusalFallbackMiddleware

client = Anthropic(
    middleware=[
        BetaRefusalFallbackMiddleware([{"model": "claude-opus-4-8", "speed": None}]),
    ],
)

response = client.beta.messages.create(
    model="claude-opus-5-5",
    max_tokens=1024,
    speed="fast",
    messages=[{"role": "user", "content": "Which cleaners should never be stored together?"}],
)
print("Served by", response.model)
```

The question first goes to Claude Opus 5.5 in fast mode, because of `speed="fast"`. If that request is refused, it moves to Claude Opus 4.8 at standard speed, since `None` removes `speed` from the retry. `response.model` names the model that served the answer. Use `None` here, not `"standard"`, and don't leave the field out, because the retry would then go at `"fast"`.